An urban-planning consultancy needs one lengthy analysis from Claude per project, printed in full once it is done. Its Python draft reads only the first item of the reply's content and assumes that the item is always text.

Two habits fix the script. First, with a `max_tokens` as large as 128000, the Anthropic Python SDK requires streaming to avoid HTTP timeouts, so the request goes through `client.messages.stream(...)`, and `stream.get_final_message()` returns the complete `Message`. Second, after the `with` block the code walks `message.content` and checks each block's type before printing its text:

```python
client = anthropic.Anthropic()

with client.messages.stream(
    max_tokens=128000,
    messages=[{"role": "user", "content": "Write a detailed analysis..."}],
    model="claude-opus-5-6",
) as stream:
    message = stream.get_final_message()

for block in message.content:
    if block.type == "text":
        print(block.text)
```

No event handling appears anywhere, since the SDK streams internally.